**Q: When's a good time to run calendar prep with Claude in Chrome? My mornings are too rushed to sit and go through it.**

Schedule it for every evening. Claude can run tasks on a schedule, so a prompt that reviews tomorrow's meetings can run the night before, and you start each morning with the prep already done. Set it up as a scheduled task in Claude Desktop: use your calendar-prep prompt, add a line asking Claude to use Claude in Chrome (the browser extension that reads your calendar and email), and set the task to require your computer. Pick an evening hour when the computer is awake and Claude Desktop and Chrome are open, because the task works only under those conditions.